A data engineer has written a small Node server that exposes tools to Claude, and he wants his GitHub Actions job to use it. He searches the list of workflow inputs for a place to describe the server and finds none.

In the Claude Code Base Action (`anthropics/claude-code-base-action`), MCP configuration travels through `claude_args`, the input that passes extra arguments directly to the Claude CLI. The flag is `--mcp-config`, and it takes either of two values.

The first is a path to a JSON file:

```yaml
claude_args: |
  --mcp-config "path/to/mcp-config.json"
  --allowedTools "Bash(git:*),Read,Glob,Grep"
```

The second is an inline JSON string wrapped in single quotes:

```yaml
claude_args: >-
  --mcp-config '{"mcpServers":{"server-name":{"command":"node","args":["./server.js"],"env":{"API_KEY":"your-api-key"}}}}'
  --allowedTools "Bash(git:*),Read,Glob,Grep"
```

The engineer can commit a file or keep the definition in the workflow step.